**A tutor that picks up where it left off**

*Language-tutoring app here. Tuesday's chat should know which verbs the student struggled with on Monday. Is there a switch so Anthropic saves that?*

The feature you want is the memory tool, though it isn't storage that Anthropic runs on your behalf. It lets Claude store information and retrieve it across conversations, using files you control. The Claude API treats it as an Anthropic-schema client tool: Anthropic publishes the schema and trains Claude on it, and your application runs each call. So when Claude asks to save Monday's tricky verbs or read them back on Tuesday, your code performs the operation and returns a `tool_result`.